During a dependency review, a DevOps lead at a game studio asks why the agent sandboxes on his cluster can't use the older command-line tool that his team already has on hand. He wants the reason for the version floor before he approves a newer release.

The worker in Claude Managed Agents self-hosted sandboxes on Kubernetes depends on two abilities of the `ant` CLI. It must read the work item's secret payload from `ANTHROPIC_WORK_SECRET_FILE`, and it must run without an environment key. Release 1.32.0 is the first `ant` release that does both, so the worker requires 1.32.0 or later. In this setup the dispatcher is the only reader of the environment key. Choosing an earlier release through `ANT_VERSION` yields an image whose worker refuses to start, so the lead should approve 1.32.0 or newer.